Many production APIs answer with a bare array. `GET /users` on a typical REST collection yields `[{...}, {...}]`, AccuWeather's Search API sends back location matches as an array, and GitHub's Events API does the same with event objects. A developer connecting such an API to the Model Context Protocol (MCP) meets friction if each array must go inside a wrapper object. That observation is part of the case for array tool outputs in SEP-2106 (created 2026-01-06, status Final).